**A security-first prompt for recovery and account changes**

Security and verification take priority when a ticket concerns recovering or changing an account. A suitable reply gives clear steps for the recovery or change, adds security tips and warnings, sets clear expectations for resolution time, and keeps a serious, security-focused tone. The routing example in the Claude Cookbook's "Basic workflows" recipe, published December 19, 2024, writes these requirements into a prompt that casts the model as an account security specialist. That prompt is the "account" entry among the four team prompts in the Python example, which is a sample implementation rather than production code.